While drafting an add-on to the Model Context Protocol (MCP) for his team's build tools, Kenji labeled it simply `build-cache`. A reviewer rejected the name, and he could not see why.

MCP extensions, the optional additions that define capabilities beyond the core protocol, are each named by a unique extension identifier with two parts:

```
{vendor-prefix}/{extension-name}
```

An official example is `io.modelcontextprotocol/oauth-client-credentials`, where `io.modelcontextprotocol` is the vendor prefix and `oauth-client-credentials` is the extension name. Identifiers follow the same rules as MCP `_meta` keys, and the prefix is mandatory. Kenji's label had only the second half. To be a valid extension identifier, `build-cache` needs a vendor prefix in front of it, followed by a slash.